An organization owner who wants members to be able to publish skills to Claude's directory goes to Organization settings > Plugins & skills and opens the "Policy" tab. Two values allow it: Open and Requires review. Both are options of the setting named Publishing, which decides whether people in the organization can publish to the directory.